**Haiku 4.5 computer use: out of beta on any cloud?**

*Maybe Azure or AWS promoted it first?*

None has. Computer use with Claude Haiku 4.5 is in beta on every listed platform: the Claude API, both Google Cloud offerings, both Microsoft Foundry hosting options, Amazon Bedrock, Amazon Bedrock (bedrock-runtime) and Claude Platform on AWS. It requires the `computer-use-2025-01-24` beta header, which pairs with the `computer_20250124` tool version.

On Microsoft Foundry (hosted on Azure), Claude Haiku 4.5 is the sole model in beta for computer use; Claude Opus 4.7, Opus 4.6, Opus 4.5 and Sonnet 4.6 don't appear there. For a Haiku model without beta status, Claude Haiku 5.5 has computer use available on all of these platforms.